Switching memory off in Claude makes monthly recaps disappear from view, but the stored recaps still exist. A user on a Free, Pro, Max, or Ultra plan who wants them removed takes a separate step: go to the Reflect page and select "Delete stored reflections" at the bottom. There is no need to turn memory back on first, since the deletion is available in either memory state.